Two kinds of work make up a Claude Managed Agents project: maintaining agent and environment definitions, and running sessions against them. Running sessions is the data plane, and application code handles it using a stored agent ID, as this PHP call shows:

```php
$session = $client->beta->sessions->create(
    agent: $storedAgentId,
    environmentID: $storedEnvironmentId,
);
```

Creating and updating the definitions is the control plane. Under the recommended split, that part is left to Anthropic's `ant` CLI rather than to the application.